**For years I've redirected Anthropic tooling with `ANTHROPIC_BASE_URL`. Same trick to change the gateway URL when `ant` talks to Claude Platform on AWS?**

Not on that platform. When the `ant` CLI (1.42.0 or later, newer for `ant apply`) is configured for Claude Platform on AWS, its requests go to the AWS gateway, and neither `ANTHROPIC_BASE_URL` nor `--base-url` is used. The gateway URL has its own pair of overrides, the `--aws-base-url` flag and the `ANTHROPIC_AWS_BASE_URL` environment variable:

```sh
export ANTHROPIC_AWS_BASE_URL=<gateway-url>

# or for a single command
ant --aws-base-url <gateway-url> models list
```

These sit alongside the region and workspace ID settings for AWS, which `ant beta:worker` doesn't read.